**How do I show users that Claude's answer got cut off?**

*Sometimes the replies in my app end mid-sentence, and people think that's the whole answer. What's a decent way to deal with it in Python?*

Two Messages API `stop_reason` values mark truncation by token limits: `max_tokens`, when the response hit the limit you set, and `model_context_window_exceeded`, when it filled the model's context window. Append a notice so readers know the text is incomplete:

```python
def handle_truncated_response(response):
    text = next((block.text for block in response.content if block.type == "text"), "")
    if response.stop_reason == "max_tokens":
        return f"{text}\n\n[Response truncated due to max_tokens limit]"
    if response.stop_reason == "model_context_window_exceeded":
        return f"{text}\n\n[Response truncated due to context window limit]"
    return text
```

The alternative is to continue generating from where the response left off. Requests that enable Resumable Messages (beta) follow that feature's own steps for these two values.